**Q: When Claude asks for several tools in a single response, I have to run them one after another, correct?**

No. Parallel tool use in the Messages API lets you run the tool calls in one Claude response at the same time. In the basic round trip, Claude calls tools that you defined, your code runs them, and the results return to Claude. With parallel tool use, your code can run the calls from the same response concurrently instead of waiting for each to finish before starting the next.

The Claude Academy course "Tool use with the Messages API" teaches this technique. It's aimed at developers whose tool loop already works, and its code uses the Python SDK.